**Why can't I find an "External Storage" resource in my AWS account?**

*Our script works with something called an External Storage. I searched our cloud account for a resource by that name and found only the bucket.*

You were looking on the wrong side. External Storage is a term from Anthropic's Admin API, where it means Anthropic's record of a bucket used for Enterprise Frontier Safeguards (EFS, beta) customer-owned storage. The record is one thing and the Amazon S3 bucket is another. You create the bucket in your own cloud account, along with its encryption key and the roles that give Anthropic access, and a workspace's Sealed Safety Data is kept there. The External Storage is what represents that bucket in Admin API requests.